**Q: We build on the API, but half the team lives in Claude Code and the rest use Claude.ai. Do we need to maintain three versions of each skill?**

One version is enough, with one condition. Anthropic's "Complete Guide to Building Skills for Claude" lists portability as a core design principle of skills, the instruction folders built around a `SKILL.md` file. Skills work identically across Claude.ai, Claude Code and the API, so a skill created once works across all surfaces without modification. The condition is that the environment must support any dependencies the skill requires. If your skill relies on a dependency, check that each of your three environments supports it, since the portability claim holds only where it does.